An analyst at a wealth management firm has spent a week assembling a spreadsheet of rival companies' figures. Some column headers are terse, and she worries that numbers will land under the wrong label or appear on slides rounded differently from her file.

Both worries are addressed by the competitive-analysis skill in Anthropic's anthropics/financial-services repository, a framework for building competitive landscape decks. When a user uploads an Excel or CSV file of competitor data, the skill tells Claude to confirm which columns map to which metrics before it starts pulling numbers. It then says: "Source-file fidelity matters: use values exactly as given, don't recalculate or re-round." So the analyst first confirms what each column means, and the values that reach the slides should be the ones in her file, digit for digit.